Scrolling through her repository's branch list, open-source maintainer Hana can't tell which branches she made and which came from Claude's sessions. She has been renaming Claude's branches by hand after each task so that they stand out.

Claude Desktop has a setting for this, called **Branch prefix**. It applies to worktree sessions in the Code tab, meaning sessions started with **Worktree** on, which run in their own Git worktree, an isolated copy of the project. Desktop prepends the prefix to every worktree branch name.

Hana opens **Settings > Code** or **Settings > Claude Code** and enters a prefix under **Branch prefix**. Worktree branch names then begin with that text, which keeps the Claude-created branches organized and easy to distinguish from her own.